**How do I see everything that's attached to a Claude project through the API? I need both the uploaded files and the text docs.**

Call the List project attachments endpoint of the Claude Compliance API:

```
GET /v1/compliance/apps/projects/{project_id}/attachments
```

One request covers both kinds of attachment. The response lists the files and the project documents that belong to the project named by `project_id`, and it includes the ID of each one. Files come back as `ProjectFile` objects and documents as `ProjectDoc` objects, together in a single `data` array. The listing gives you identifiers and metadata. To read an attachment's content, you take its ID to a separate download endpoint.